Sofia, a startup CTO, looks at her Claude Code dashboard and is puzzled: a long session on a big codebase shows only a small number of input tokens per request. She wonders whether the telemetry is dropping data.

The number covers only part of the input. On Claude Code's OpenTelemetry `claude_code.api_request` event, `input_tokens` leaves out any tokens read from or written to the prompt cache. Those have their own attributes: `cache_read_tokens` counts tokens read from the cache, and `cache_creation_tokens` counts tokens used to create cache entries. `output_tokens` holds the output count.

A panel that plots `input_tokens` alone hides the cached portion. Sofia should chart it next to `cache_read_tokens` and `cache_creation_tokens` to see the uncached, cache-read and cache-written parts of each request side by side.